**Decision guide: controlling models in Claude Code for an organization**

Two questions settle which control to use: whether you want to limit choice or only set a starting model, and how your members connect.

**To limit which models members can run**

- *Claude Enterprise plan, with sessions on the Anthropic API or an LLM gateway deployment:* disable models in the claude.ai admin console. These organization model restrictions need Claude Code v2.1.187 or later.
- *Gateway credential, company sign-in, or any other provider:* organization restrictions don't reach these sessions. Use `availableModels`, the settings allowlist of models.
- *No Claude Enterprise plan, including members who authenticate through the Anthropic API:* the Claude Console offers no model restriction control. Put `availableModels` in managed settings and add `enforceAvailableModels` so the Default option is covered too.

Where both controls are in force, a model must pass both: `availableModels` has to permit it and the organization must not restrict it.

**To choose the model members start on**

- *Claude Enterprise plan, with sessions authenticated with the Anthropic API:* set an organization default model in the claude.ai admin console, for everyone or per custom role. The Default option then resolves to it. This needs Claude Code v2.1.196 or later.
- *Anywhere else, LLM gateway deployments included:* set the `model` key in managed settings.

The two console features differ in reach. Restrictions extend to LLM gateway deployments, and the organization default does not.

**A default does not limit anyone.** It yields to `--model`, `ANTHROPIC_MODEL`, and a `model` value in managed settings or `--settings`. Unless an admin turns on override, it also yields to a `model` value in user, project or local settings, including one saved with `/model`. If members must not select a model, restrict it.